# Worked example: an afternoon with a claude.ai usage limit in Claude Code

Priya runs an interactive Claude Code session (v2.1.234 or later) signed in with her claude.ai subscription, with automatic continue at its default of on. Midway through a refactor, Claude hits a usage limit, and the bottom of the session shows:

```text
Usage limit reached · limit resets 3:45pm
Continuing automatically at 3:45pm · esc to cancel
```

**She sends a follow-up prompt.** Claude Code stops waiting and submits it. The prompt runs into the same limit, so it stays in the conversation and a new wait begins.

**She decides to review the code first.** With the prompt empty, she presses `Esc` and sees a line starting `Automatic continue cancelled`. Pressing `Ctrl+C`, or choosing **Don't continue automatically** in `/rate-limit-options`, would have done the same. Nothing will now continue until she acts, and Claude Code won't begin another wait unasked during this reset window, though the next window starts fresh.

**She changes her mind.** She can send a prompt or restart the countdown. She runs `/rate-limit-options` and picks the row starting **Wait here, then continue automatically**. She leaves the terminal open, because exiting Claude Code would end the wait and resuming the session wouldn't restart it.

**Later she hits the weekly limit, which resets in three days.** A reset more than 24 hours away gets no automatic wait. Since she is at her own terminal, Claude Code opens the usage-limit options menu, which it does once per reset window, and she can choose the same row there. In a Remote Control or agent team teammate session, she would have needed to run `/rate-limit-options` at that terminal to see the menu.